Last Tuesday a restaurant-inventory agent ordered forty cases of lemons. The owner asked why, and the developer had nothing to inspect, because a cleanup step in his script removed every session as soon as its run ended.

On Claude Managed Agents, the better default is to leave sessions in place after a run. A finished session is the debugging record in the Console session viewer, which is where the developer would have looked into the lemon order. The fix is to take the cleanup step out of the script.

Both cleanup operations are one-way. In the SDK's beta namespace, `client.beta.sessions.archive(sessionId)` makes a session read-only with no unarchive, and `client.beta.sessions.delete(sessionId)` is permanent. Neither belongs in the routine end of a job. They are for the occasions when the person who owns the sessions explicitly asks for a particular one to be archived or deleted.